Review mode and auto mode are the two ways a person controls what Claude Tag posts to a Slack channel after using that person's personal connectors, the tools linked to their own Claude account. In review mode, the person sees each response before it posts. In auto mode, the response posts automatically unless Claude determines there is sensitive content that needs their review. The choice belongs to the person whose connectors are being used.